A Go service behind a data-cleanup product looks up a job record by ID whenever its agent reports a failure. Occasionally the ID is an empty string and the lookup finds nothing.

That empty value is expected in Claude Managed Agents (beta). For sessions whose agent has dynamic workflows turned on, `workflow_run.error` covers two cases: an error of a workflow run, and a start that the server refused. It includes `error` and `workflow_run_id`, spelled `Error` and `WorkflowRunID` in Go. When no run was created, the ID is `null`, which appears as `""` in Go, `None` in Python, `nil` in Ruby and `Optional.empty()` in Java.

The handler should test for the empty ID first and log the error without a lookup. A run that ends in error gets this event, with the same error, before its `workflow_run.status_ended`, so alerting on both events would report one failure twice.